Teams that route Claude API traffic through a proxy or gateway face two risks around an interactive Admin API session with the `ant` CLI. During the session, the intermediary could receive the `org:admin` token; afterward, calls from the same shell could keep bypassing it. Both trace to one environment variable, `ANTHROPIC_BASE_URL`. Clear it ahead of exporting the token, and once finished either restore its earlier value or close that shell.

```bash
unset ANTHROPIC_BASE_URL
```